Branchline is a Claude marketplace plugin that shows a repository's Git history beside the chat. Its listing makes two claims about how it behaves. The view of the Git history updates by itself, and the plugin does not alter the repository unless it asks first. In the listing's own words, "It updates by itself and never changes the repository without asking."